**Q: Where does the demand intake get saved, and what do I run next?**

The demand-intake skill in Anthropic's litigation-legal plugin (claude-for-legal repository) first builds a slug, a short identifier made from the title, the counterparty and the year-month. It then writes the intake to a folder named with that slug:

```
~/.claude/plugins/config/claude-for-legal/litigation-legal/demand-letters/[slug]/intake.md
```

After saving, the skill has Claude confirm with the message "Intake saved. Run `/litigation-legal:demand-draft [slug]` when ready." The next step is that drafting command with the same slug, which starts the demand-draft skill that reads `intake.md`.